Generation in the Claude API can end in seven ways: a natural finish (`end_turn`), the token limit (`max_tokens`), a custom stop sequence (`stop_sequence`), a request to call a tool (`tool_use`), a resumable pause (`pause_turn`), a safety refusal (`refusal`), or output that never matched the schema (`schema_enforcement_failed`). An application learns which one occurred by reading the response's `stop_reason` field.